Before designing a table for a game studio's internal dashboard, front-end developer Kwame needs to know which columns he can fill from a single call that fetches the studio's agents on AWS.

The List Agents endpoint of Claude Managed Agents on Amazon Bedrock (`GET /anthropic/v1/agents`, beta) returns a `data` array of `BetaManagedAgentsBedrockAgentListItem` objects. Each has nine fields: `type` (always `"agent"`), `id`, the human-readable `name`, `model`, `version`, `resource_arn`, `created_at`, `updated_at` and `archived_at`. One item looks like this:

```json
{
  "id": "agent_011CZkYpogX7uDKUyvBTophP",
  "archived_at": null,
  "created_at": "2026-03-15T10:00:00Z",
  "model": {
    "id": "us.anthropic.claude-sonnet-5-5"
  },
  "name": "My First Agent",
  "resource_arn": null,
  "type": "agent",
  "updated_at": "2026-03-15T10:00:00Z",
  "version": 1
}
```

Kwame can show `name` as the row label and use `id`, the unique identifier, as the row key. His table needs an empty state for `resource_arn` and `archived_at`, because both of those fields can be null.